Cowork sessions that run in cloud environments managed by Anthropic are called remote sessions, and the Compliance API can enumerate them. The reach of the listing follows the key: it covers the organizations which that key is allowed to read. To get the list, send a GET request carrying the `anthropic-version` header and, optionally, the `x-api-key` header to `/v1/compliance/apps/sessions/remote`. That operation is named List remote sessions.